Written artifacts, meaning published write-ups of what a team did and learned, are in Andy Fang's opinion the most scalable way to distribute learnings. The DoorDash co-founder and CTO advised engineering leaders to encourage people to share them, speaking with Boris Cherny near the end of their Office Hours interview. He pointed to a byproduct as well: the company ends up having artifacts that AI agents can read.